**Questions Team and Enterprise admins ask about Claude Design**

*Does each person have to supply brand files before making a design?*
No. A design system, the organization's shared brand and component definition, needs to be set up by a designer only once. Every project created in the organization then applies it automatically, and members can simply begin creating.

*We run two product brands. Are we limited to one look?*
An organization may hold multiple design systems, so separate brands or sub-teams can each have their own.

*Could code inside a generated prototype read someone's Claude session?*
Code in a preview cannot reach the user's Claude account, login, or the editor. Previews are rendered in a sandboxed iframe hosted on a separate content domain that Anthropic operates, which also helps keep one project's preview apart from the others.

*If I remove a person's access to a preview, how long until it takes effect?*
The lockout is immediate. Preview access depends on signed tokens, which are short-lived passes, and Claude re-checks them against your sharing permissions each time someone opens the preview.

*How do we export or archive finished work?*
Claude Design exports to HTML bundles, PPTX, PDF, and Google Slides. Designs can also go to Claude Code as a hand-off to engineering, or be sent to partner tools.